**Deduplication can hide a call that is still waiting**

Reconnect code for a Claude Managed Agents (beta) session often lists past events only to record their IDs and skip them on the live stream. A tool call that paused for approval earlier is among those skipped events, yet reconnecting does not answer it. While reading history in the Ruby SDK, look for any call with `evaluated_permission == :ask` that lacks both a confirmation and a result. Each such call, like any that pauses afterwards, needs a `user.tool_confirmation`; choose `"deny"` if nobody is watching, and never approve everything.

```ruby
client.beta.sessions.events.send_(
  session.id,
  events: [{type: "user.tool_confirmation", tool_use_id: past.id, result: "deny"}]
)
```